After sending Claude a message in Slack, the way to tell that it was received is to look at the bottom of the thread. A DM shows the words "is thinking…" there and offers no button for stopping Claude. A channel thread shows a status that includes a **Stop** button. Either form confirms that Claude has the message, and Claude Tag calls this element the working indicator.